**Q: Is the agent handed the full text of every repo skill at startup?**

What it receives at startup is three details per skill. After Claude Managed Agents (beta) scans the root `.claude/skills` directory of a mounted GitHub repository, the agent gets each discovered skill's name, its description, and its path in the sandbox.

The reading comes later. When a task matches a skill, the agent reads that skill's `SKILL.md`, along with any scripts and resources it bundles. With `code-review` and `release-process` both discovered, a request to prepare a release is the kind of task that leads the agent to open the `release-process` files. Discovery relies on the `read` tool from the agent toolset, which is on by default.